Nadia maintains an online store's backend and relies on the Sentry autofix quickstart, a Claude Managed Agents app in `managed-agents/sentry-autofix` of `anthropics/claude-quickstarts`, to turn new production errors into pull requests. One morning an error that arrived overnight has no pull request, and the session started for it appears to be waiting rather than working.

One known cause is a tool permission that has drifted to `always_ask`. That setting requires someone to approve each call to the tool. Sessions in this quickstart are started by a webhook, and nobody is watching them, so the approval never comes. The session parks and no pull request opens. The quickstart lists this among its known limitations, under MCP tool permissions after agent updates. Nadia's next step is to open the Managed Agents Console and confirm that the five Sentry MCP tools are enabled with **always allow**.